**`structuredContentOmitted` in `tool_use_result` (TypeScript Agent SDK)**

`structuredContentOmitted: true` replaces `structuredContent` on a user message's `tool_use_result` when an MCP tool's structured content serializes to more than 1,048,576 characters of JSON. Claude Code applies this cap from v2.1.287. Two kinds of tools differ. Those from in-process SDK servers are exempt and deliver the object whole. A tool whose `tools/list` entry declares an MCP Apps `ui://` resource has a limit of 8,388,608 characters on v2.1.295 or later, and versions before v2.1.295 exempt it.

```typescript
function wasOmitted(message: SDKUserMessage): boolean {
  const result = message.tool_use_result as { structuredContentOmitted?: boolean } | undefined;
  return result?.structuredContentOmitted === true;
}
```